# Troubleshooting: an MCP client does not use OAuth Client Credentials

**Symptom.** A background job or CI/CD pipeline is meant to reach an MCP server with application-level credentials, but the MCP client it uses does not authenticate that way.

**Background.** The OAuth Client Credentials extension, identified as `io.modelcontextprotocol/oauth-client-credentials`, lets an automated system connect to an MCP server without a user approving access in a browser. The client presents either a client ID and secret or a signed JWT assertion to the authorization server and receives an access token. Because this is an extension of the Model Context Protocol, two causes are worth ruling out first.

**Cause 1: the client does not implement the extension.** Support differs from one MCP client to another. That one client handles client credentials tells you nothing about a second one, so do not assume that a particular client has the feature. Look it up in the MCP client matrix, which reports the current implementation status across MCP clients.

**Cause 2: nobody opted in.** MCP extensions are opt-in, and none of them is active by default. This holds for OAuth Client Credentials as well, so even a client that implements it has to be set up to use it. With the official TypeScript SDK (`@modelcontextprotocol/client`), that setup includes creating a provider such as `ClientCredentialsProvider` or `PrivateKeyJwtProvider` and passing it to the transport as `authProvider`.

**Order of checks.**

1. Confirm in the client matrix that your MCP client supports the extension.
2. Confirm that the extension has been opted into, since it will not be on by itself.
3. Confirm that this is the right flow. When a human user should explicitly authorize access, use the standard MCP authorization flow instead.